Threshold compaction works with models from five Claude families. It is the Claude Platform beta feature that summarizes older context automatically at a token threshold, and the supported model IDs are:

- Fable: `claude-fable-5-2`, `claude-fable-5-1`, `claude-fable-5`
- Mythos: `claude-mythos-5-2`, `claude-mythos-5-1`, `claude-mythos-5`, `claude-mythos-preview`
- Opus: `claude-opus-5-6`, `claude-opus-5-5`, `claude-opus-5`, `claude-opus-4-8`, `claude-opus-4-7`, `claude-opus-4-6`
- Sonnet: `claude-sonnet-5-6`, `claude-sonnet-5-5`, `claude-sonnet-5`, `claude-sonnet-4-6`
- Haiku: `claude-haiku-5-5`, `claude-haiku-4-5-20251001`